After an afternoon spent rebuilding a plugin archive that keeps being refused, a developer at an elevator-maintenance company finally prints the full error body. The archive was never the problem.

Some Plugins API errors for Claude Enterprise organizations describe the surroundings of a request, and `error.details.error_code` identifies them. `sandbox_egress_restricted` (403) means the call came from a sandbox in which Claude runs code, and that sandbox has restricted network access. The request has to be sent from outside the sandbox.

`cmek_key_disabled` and `cmek_key_network_blocked` (both 400) mean the organization's customer-managed encryption key is unavailable. While it is, archive downloads, creates, version creates and served-version changes return these errors, and restoring the key clears them. Editing the plugin's files fixes none of these three codes.